A travel booking startup wants its itinerary agent to begin each conversation normally and then switch to background tool calls once a customer requests a slow fare search. The developer also plans to flip the same switch separately for each helper agent.

Neither step matches how Claude Managed Agents (beta, header `managed-agents-2026-04-01`) works. Async tools, which let the agent keep working and respond while tool calls run, are controlled by the session's `async_tools` setting. That setting can't be changed after the session is created, so the decision comes before the conversation starts. One setting also covers the primary thread, the subagents, and the threads of workflow runs.

If a fare search might come up, the startup enables the setting in the creation request, shown here in Python:

```python
session = client.beta.sessions.create(
    agent=agent.id,
    environment_id=environment.id,
    async_tools={"type": "enabled"},
)
```